`inferenceModels` is the configuration key that lists the models in the Claude Desktop on third-party (3P) model picker, and its first entry is the default model. In version 20.12914.0 or later, moving a different model into first place overrides users' earlier model choices one time, no later than their next start of Claude Desktop. Afterward, each user is free to select another model. Some choices are exempt from the override, such as models with custom names. If the new list arrives on a device before its user has started version 20.12914.0, no saved choice is replaced.